A Bedrock sign-in is one of the ways Claude for M365, Anthropic's add-ins for Office apps, authenticates in a third-party platform deployment, where the add-in uses the organization's own model endpoint. During this sign-in, the add-in sends the user's Entra ID token to AWS. AWS exchanges the token for short-lived credentials. This follows the add-in's general handling of sign-in credentials, which go to the services that the sign-in is for.